**Q: How many always-on agents was OpusClip working on, and what were they?**

Three. OpusClip's B2B revenue team, which builds its go-to-market tools with Claude Code, was actively building toward three proactive agent use cases, meaning agents that act continuously instead of waiting for a slash command or a scheduled report. The first is an agent that triages inbound replies to campaigns. The second is a pre-call research agent that prepares a brief ahead of meetings. The third is an account-health watcher for CSMs (customer success managers). In Anthropic's customer story about OpusClip, all three appear as work in progress, following the on-demand workflows the team already used for call intelligence, renewal briefs and customer dashboards.